An invoice-parsing service calls Claude from a dozen places in its codebase. The developer wants some calls processed in the United States and wonders whether she must edit every call or can set the location once.

With the Claude Messages API, both routes exist through data residency. The per-request route is to add `inference_geo` to any `POST /v1/messages` call on a supported model such as Claude Sonnet 5:

```json
"inference_geo": "us"
```

The value `"us"` runs inference only on US-based infrastructure, while `"global"` lets it run in any available geography. The second route, on the Claude API, is a default for the whole workspace (the grouping that her API keys belong to), set with `default_inference_geo` in the Claude Console. If only a few calls need US processing, the request parameter suits her. If all of them do, the workspace default saves editing each call.